A team running a research-paper summarizer asks the Claude API to compare consecutive requests, and the comparison reports no difference. One developer concludes that the cached prompt must have been reused and removes cached-token counts from the logs.

The conclusion doesn't follow. Cache diagnostics, the feature doing the comparison, examines request structure: whether the model, system prompt, tools, or message history diverged from the request identified by `diagnostics.previous_message_id`. Its result is independent of whether the prompt cache actually hit.

Two fields on the response answer two separate questions, and they are meant to be read together. The `diagnostics` field describes the first point where the request diverged from the previous one. The count in `usage.cache_read_input_tokens` shows the cache side, and it drops to zero on a miss. The summarizer's logs should record both values for each turn.